**Preparing a notebook to analyze PDFs with Claude**

A graduate student opens an empty Python notebook, planning to have Claude read company earnings PDFs and chart the results. He sees `import fitz` in example code and cannot tell which package provides it.

In the Claude Cookbook recipe "Using Haiku as a sub-agent", `fitz` is how PyMuPDF, the library that opens and renders the PDFs, is imported. The recipe installs four libraries with one line:

```python
%pip install anthropic IPython PyMuPDF matplotlib
```

It then imports PyMuPDF and creates the Claude API client from Anthropic's Python SDK:

```python
import fitz
from anthropic import Anthropic

client = Anthropic()
MODEL_NAME = "claude-haiku-5-5"
```

The `client` object sends requests both to Claude Haiku 5.5, which extracts information, and to Claude Opus 5.5, which orchestrates. The graph that accompanies the final answer uses matplotlib.